**Question:** As an admin (not an owner) of our Claude parent organization, can I create a key that spans all of our organizations?

**Answer:** That depends on the key's scopes. Under Centralized Management, the roles are:

* **Group scopes only:** a parent organization owner or admin, so you qualify.
* **Compliance API scopes:** a parent organization owner, so you would need an owner to do it.

These cross-organization keys are created and deleted on the API keys page of admin.claude.com (https://admin.claude.com/api-keys), under **Identity and access**. All of this assumes that your parent organization is enrolled in Centralized Management and includes a Claude Enterprise organization. If it isn't, create a key in each organization.